**Answering the host without leaving the conversation**

After settling on brownies with Claude's help, Jamal, a night-shift nurse, still has to tell the party's host what he is bringing. Normally he would pick up his phone later, and quite possibly forget.

The "Read and Send iMessages" extension of Claude for Desktop on a Mac covers this step, because it lets Claude both read messages and send replies. It is installed from Extensions in the desktop app's Settings.

Jamal continues the same conversation with a plain request: "Please send Sarah a message back saying I'll bring brownies for 15 people. Let her know I can make a small gluten-free batch too." Claude sends the reply to the host through Messages. The extension belongs to the desktop app on a Mac and is not an iPhone integration, so Jamal makes the request at his computer.